An organization that wants no installed mods and no hooks at all in Claude Code has to give up its own enforcement hooks as well. Under this policy a managed `PreToolUse` hook stops blocking tool calls, the organization's mods (plugins whose code runs inside Claude Code) halt along with everyone else's, and both `/goal` and custom status lines quit working. This broadest of the mod settings is applied in managed settings by giving the value `true` to `disableAllHooks`.